**Once I've reported that a Claude response contained my personal data, how does Anthropic decide what to do? Is there one standard answer for everybody?**

Anthropic says it considers the specific circumstances of your request, and it does so in accordance with local legal requirements. The details you supply help with that assessment, so Anthropic asks for things like your name, email address, screenshots or details of the response, the prompt used, or the URLs referenced. Privacy rights are not absolute, and a request may be declined where Anthropic has a lawful reason. This approach is described in Anthropic's privacy guidance for consumer products such as Claude Free, Pro and Max.